Because the Claude Java SDK's beta tool runner cannot currently put `cache_control` on the enclosing `tool_result` block, prompt caching has to be requested one level down, on the text the tool returns. That text is built as a block with its own marker:

```java
BetaTextBlockParam.builder()
    .text(largeResult)
    .cacheControl(BetaCacheControlEphemeral.builder().build())
    .build()
```

The block is wrapped with `BetaToolResultBlockParam.Content.Block.ofText(...)` and placed in a list, so the tool's return value is created with `BetaToolResultBlockParam.Content.ofBlocks()` instead of `ofString()`.